Viktor wanted his company's Claude Desktop rules to apply on SSH hosts that carry their own Claude Code managed settings, so he edited the shared settings template. The next morning, Windows users said their local Code sessions no longer started.

He had set `parentSettingsBehavior` to `"merge"`, which stops those managed settings from replacing the Claude Desktop policy. Its reach goes beyond SSH: it covers every application that starts Claude Code under those settings, including Claude Desktop's local Code sessions, and it lets that application's allow rules and sandbox allowlists apply. The template also set `sandbox.failIfUnavailable` to `true`. With both in place, any session whose policy asks for a sandbox doesn't start on Windows, or on any other machine where the sandbox can't start. Before rolling out `"merge"`, an administrator should check which machines and applications read those settings.